Enterprise Frontier Safeguards (beta) defines the response file as the way to answer a Safety Case without using the Safety Cases API. A Safety Case is Anthropic's request that your team investigate a set of messages, and the response file reports that the investigation took place and what it concluded. Your team writes it to the Case bucket, the same bucket that holds the Safety Case. Anthropic doesn't notify you when the file is invalid, so compare it with the validity rules yourself, including those on path, fields, categories, size and encoding.